Marisol opened her garden shop nine months ago, and with spring ahead she wants to know how much extra potting soil to buy for the busy stretch. The inventory-planner skill in Anthropic's small-business plugin (GitHub repository anthropics/knowledge-work-plugins) tells Claude to apply seasonality only when there is at least a year of sales history. With a full year, Claude compares the coming period against the same period last year and adjusts the order.

Marisol's history is shorter than that, so the skill has Claude say so and make no adjustment. In the skill's words, a seasonal multiplier invented from nine months of data is "a guess wearing a suit." Claude asks Marisol about her season instead, because an owner knows it better than a short history does. The skill's `reference/seasonality.md` file covers both paths.